**If Claude's script calls my tool mid-run, does the model still read every result?**

*I've built plenty of agent loops, and my mental model is that any tool output ends up in the context window no matter how it was requested. Same for programmatic tool calling on the Claude API?*

No, and that difference is the purpose of the feature. In programmatic tool calling, Claude composes tool calls into a script that runs in the code execution container. When the script invokes a tool, three things happen in order:

1. The container pauses.
2. The tool call executes.
3. The result returns to the running code, not to Claude's context.

The script then handles the result with normal control flow. Only its final output goes back to Claude.